The Law Student plugin's page in the Claude marketplace lists its skills under the heading "What's included". They are `bar-prep-questions`, `case-brief`, `cold-call-prep`, `cold-start-interview`, `customize` and `exam-forecast`. Each entry on the page pairs the skill's name with a short description of its job, such as bar practice questions, case briefing, preparation for being called on in class, or analysis of a professor's past exams.